**`client.beta.environments.delete` worked, so I wrote `client.beta.agents.delete` next. Why is Claude Managed Agents inconsistent here?**

The two resources have different method sets. In the Python and TypeScript SDKs, environments, sessions, vaults, credentials and memory stores each offer `create`, `retrieve`, `update`, `list`, `delete` and `archive`.

Agents stop one short: `create`, `retrieve`, `update`, `list` and `archive`. Session threads also lack `delete`, offering only `list`, `retrieve` and `archive`.

To retire an agent, then, you call `client.beta.agents.archive`. Be certain before you do, because archiving is permanent. The agent becomes read-only, new sessions cannot reference it, and there is no unarchive.